**Decision guide: handling streams and tool results in a Claude SDK**

The CLAUDE.md file of anthropics/anthropic-sdk-rust, home of the Anthropic SDK for Rust, includes streaming and tool rules that the Claude SDKs share. An accumulator is the code that builds up a message from streamed events. Each case below pairs a situation with the required handling.

**A content block starts.** Don't assume that deltas will follow. `redacted_thinking` blocks, server-tool results and MCP tool results arrive complete in `content_block_start`. A compaction block arrives as a placeholder plus one delta. New block types keep appearing, so the default is to pass a whole block through.

**A `message_delta` arrives.** Decide field by field:

- When the key is omitted, keep the earlier value.
- When the key is present, replace the earlier value, even if the new one is an empty list.
- When a usage counter is `null`, treat it as omitted.

**An `error` event arrives.** The response was already a 200, so the failure never receives the error class for an HTTP status or an error code. Read `error.type` in the event to learn which failure it is.

**A tool fails in the tool runner.** This isn't an SDK failure. The runner sends the failure to the model as a tool result marked `is_error`.

**The stream has been accumulated.** The helper returns the non-streaming `Message`. That shape is one of the things on which the SDKs match each other, along with header semantics and model-visible strings. Client-side policies, such as the non-streaming `max_tokens`/timeout guard, are matched too where the SDK has them.